Network access for Claude Managed Agents (beta) is configured on the environment, and the starting point is limited networking with no extra options filled in. Only a real need from the job justifies setting `AllowedHosts`, `AllowPackageManagers` or `AllowMcpServers`. In C#, the setting is nested two levels deep in the request to `client.Beta.Environments.Create`: an empty `BetaLimitedNetworkParams` goes in `Networking`, inside a `BetaCloudConfigParams` assigned to `Config`.

```csharp
Config = new BetaCloudConfigParams { Networking = new BetaLimitedNetworkParams() },
```